More than one description can fit an MCP tunnel install in Claude Enterprise that has just had a forward proxy configured, so order settles the next step. Take a new install whose setup failed: failure is checked first, and you run setup again. If nothing failed and you were adding a cluster or a host, pick those steps back up. Other new installs go to Set up with Helm or Set up with Docker Compose, from the beginning or the point you reached. A stack that is already running applies the change. The rule is to use the first case that applies.